The clinical-trial-protocol skill's template hematologic toxicity table, in Anthropic's anthropics/healthcare repository, holds the drug for Grade 3 neutropenia (ANC, absolute neutrophil count, 0.5-<1.0 × 10^9/L) until ANC ≥1.5 × 10^9/L. Treatment restarts at the same dose if recovery takes ≤7 days, one level lower if longer. Grade 4 (<0.5 × 10^9/L) uses the same threshold and a one-level reduction. Febrile neutropenia means hold, hospitalize and give broad-spectrum antibiotics until afebrile for 48 hours with ANC ≥1.5 × 10^9/L, then reduce one level and consider G-CSF prophylaxis; a second occurrence despite G-CSF ends treatment. These are template values for preliminary protocols.